**The tool runner object is iterable**

The runner returned by `client.beta.messages.tool_runner(...)`, a beta feature of the Anthropic Python SDK, can be placed directly in a `for` statement. Iterating over it drives the agentic tool-use loop, in which Claude calls tools and continues with their results, and each pass yields one Claude message for that turn. The Claude Cookbook compaction tutorial of November 24, 2025 counts turns this way with `claude-sonnet-4-6`.

```python
runner = client.beta.messages.tool_runner(
    model="claude-sonnet-4-6",
    max_tokens=4096,
    tools=tools,
    messages=messages,
)

turn_count = 0
for message in runner:
    turn_count += 1
```